To save effort, an operations lead at a health insurer wants one opening block that she can paste into every decision letter, whether the request is approved, denied or pended. She needs to know which fill-in fields work in all three.

In the Prior Authorization Review skill, a Claude Code skill in the anthropics/healthcare repository, letter templates use placeholders, bracketed names that are replaced automatically. Eleven of them are common to all notification letters:

```
[DATE]
[PROVIDER_NAME]  [PROVIDER_NPI]
[MEMBER_NAME]  [MEMBER_ID]  [DOB]
[SERVICE_DESCRIPTION]
[CPT_CODES]  [ICD10_CODES]
[POLICY_ID]  [POLICY_TITLE]
```

They cover the current date, the provider, the member, the requested service, its procedure and diagnosis codes, and the coverage policy. Her shared block can use any of these. Fields such as `[AUTH_NUMBER]` belong to a single letter type and stay out of it.